**Are the two Google Cloud options the same for tracing?**

*Google Cloud is Google Cloud, right? I figured "Anthropic managed" and "Google managed" would give me identical OpenTelemetry support for Claude.*

They differ on Managed Agents. Claude Models on Google Cloud (Anthropic managed) covers OpenTelemetry tracing for two APIs, while the Google managed offering lists one.

| Offering | Messages API | Managed Agents |
| --- | --- | --- |
| Anthropic managed | Available | Available |
| Google managed | Available | Not listed |

Wherever tracing is available, it applies to all models. An application that only calls the Messages API can be traced on either offering. One that needs traces of Managed Agents sessions on Google Cloud should use the Anthropic managed offering.